An Inference hooks tool call frame, which lists Claude's tool calls for a Claude Enterprise organization's AI security server, contains each call's arguments and not its result. The server sees a result only when it is sent back to Claude in a later prompt frame, normally inside a `tool_result` block. Claude Code and Cowork have an exception: a result arriving while Claude works on something else can come in a `text` block of a `user` message. Some results are swapped for a placeholder or left out.